After a planning day, a product owner named Mei holds two documents: rough notes from the morning meeting and a long specification for the next feature. Turning both into trackable work by hand means a lot of copying into Jira.

The Atlassian MCP plugin, which links Claude Code to Atlassian Cloud products, automates these two workflows. It converts meeting notes into Jira tickets. It also turns specification documents into organized backlogs with proper Epic hierarchies, where an Epic is the parent item that has child tickets beneath it. Once her Atlassian Cloud account is connected, Mei can use the wording from the plugin's Claude marketplace listing: "Create Jira tasks from these meeting notes" for the first document, and "Convert this spec document into a backlog with an Epic and child tickets" for the second.